A thinking block in a Claude API response contains a summary of Claude's reasoning, not the raw reasoning itself. Thinking is the work Claude does before it answers. Claude produces its full thinking, and a different model then writes the text that appears in the block. That summary keeps the key ideas of the full thinking, so a developer can follow the main line of reasoning without seeing Claude's exact words.